`/v1/organizations/invites` is the Claude Admin API path for organization invites. The Admin API covers administration of an Anthropic organization rather than sending messages. In the Python SDK, invites sit under `client.beta.organization.invites`, whose methods are `create`, `list` and `delete`. The `ant` CLI has a matching command group:

```bash
ant beta:organization:invites create
ant beta:organization:invites list
ant beta:organization:invites delete
```

These lines show the command names only, without their arguments.